**The `read` tool as a path for instructions**

`read` can turn files into instructions for a Claude Managed Agents (beta) agent in two ways. With a GitHub repository mounted, an agent holding `read` loads the skills in `.claude/skills` as agent instructions, and nothing reviews them first. In a cloud environment, reading a file can also load `CLAUDE.md` and `AGENTS.md`. Mount only repositories you trust. Any repository, package or archive that a person outside your team can write should be handled as untrusted input, since its author may control those files.